**Order of the first settlement steps in the desk_agent Acme manual?**

The live-call settlement procedure, Section 9 of the fictional Acme Insurance manual in the desk_agent eval (part of the latency cookbook in Anthropic's claude-cookbooks repository), opens with five steps that are worked in order. Step 9.1 checks whether coverage is in force, 9.2 applies the exclusions, 9.3 finds which coverage responds, 9.4 computes the adjusted repair cost, and 9.5 runs the total loss test. Each of the first three can end in the verdict DENY: 9.1 when coverage is not in force, 9.2 when an exclusion reaches the whole loss, and 9.3 when the policy does not carry the coverage that responds.